"Cheaper, but no worse" has to become something an optimizer can be held to. For a Claude-powered app it becomes three conditions: held-out quality stays inside a band named before running, cost falls by more than a margin registered in advance, and the effect predicted for the change is visible in the data, such as fewer tool calls after an edit meant to remove duplicate lookups. These are the adoption gates. They define the search's objective and are written into the plan sign-off.